**We restored Anthropic's key access an hour ago. Where are the missing responses?**

Someone removed Anthropic's access to our encryption key over lunch, and a few hundred Claude requests failed. Access is fixed now, and I keep waiting for those requests to go through.

**Answer:** Stop waiting, because they won't rerun. On Claude Platform, re-enabling a revoked or disabled customer-managed key (CMEK), or restoring Anthropic's access to it, lets Anthropic decrypt what the key protects again. Requests that failed while the key was unusable aren't retried, so your application has to send them again if you still need the results. A CMEK is a key held in your own key management service, available through Enterprise Frontier Safeguards (beta) or Enterprise Data Controls.